Claude Opus 5.6 (`claude-opus-5-6`), Claude Opus 5.5 (`claude-opus-5-5`), and Claude Sonnet 5.6 (`claude-sonnet-5-6`) always use adaptive thinking on the Claude API, and a request cannot turn it off. Adaptive thinking is the mode in which Claude determines when and how much to think, so these three models can still skip thinking for a request that doesn't need it. The control left to the developer is depth: the `effort` parameter in `output_config`, such as `output_config: {"effort": "medium"}`, steers how much thinking happens.